The `/memories` prefix in Claude API memory tool requests (Claude 4 and later models) names no fixed location by itself. The application's handler, the code that runs Claude's memory commands, maps the prefix onto real storage. A per-user directory is one possible mapping, and keys in a database are another. Whatever the backing store, the handler must restrict every memory operation to the `/memories` directory and reject paths outside it, a safeguard known as path traversal protection.